**Decision guide: which spending control on Claude Platform fits the need**

Claude Platform offers several controls that limit spend, and only one of them lowers what a typical task costs.

| Need | Control | Behavior |
|---|---|---|
| Lower cost per task | Task budget | The model sees it and paces itself; advisory |
| Cap one agent session | Managed Agents session budget | Hard dollar stop |
| Cap a whole workspace | Workspace spend limit | Final backstop for the workspace |
| Cover usage a Default Workspace limit misses | Organization spend limit | Covers that usage |

**Choose a task budget when the goal is savings.** A task budget is a token allowance for a task that is visible to the model, and that visibility is why it saves money. Because it steers the model and does not stop it, verify on your own workload that the model keeps to it. Task budgets are in beta, carry a streaming requirement and are not available on every current Claude model, so check your model before building on them.

**Choose a backstop when the goal is limiting damage.** A Managed Agents session budget is a hard stop in dollars; its amount is given in cents, so "500" means $5. A workspace spend limit is the last line for everything in the workspace. Neither one saves per-task money.

**Check which workspace you are in.** On the Default Workspace, the workspace spend limit can miss some usage, Managed Agents sessions being one example. The organization's spend limit covers that usage, so it is the one to rely on there.